**Q: My app calls the Claude API and now and then a request gets refused. Can I deal with that in my own code?**

Yes. On Claude Platform, one way to handle a refusal, meaning a response in which the model declines the request, is a client-side retry. The pattern has three parts. First, your code detects that the request was refused. Second, it sends that request to a second model. Third, it keeps the conversation on the second model, so later turns go to the model that accepted the retry. All three steps live in your application. Anthropic's refusals and fallback examples cover this approach under the title "Retrying a refused request on another model."